**Response validation in Claude structured outputs helpers**

Response validation is the final step of some Claude SDK helpers for structured outputs. It checks Claude's response against the developer's original schema, with all of its constraints included. The check runs in your code. A field defined with `minimum: 100` is therefore still tested against that limit, although the helper removed the constraint from the schema it sent to Claude. The step applies only if the helper in use validates responses.